A context-compaction notice is prompt text telling Claude that its agent harness, the software running the agent loop, compacts context or allows saving it to external files, as Claude Code does. Without it, current Claude models (Claude 4.6 and later, Claude Haiku 4.5) might sometimes try to wrap up near the context limit. An excerpt of sample wording:

```text
Your context window will be automatically compacted as it approaches its limit, allowing
you to continue working indefinitely from where you left off. Therefore, do not stop
tasks early due to token budget concerns.
```

The prompt can also ask Claude to save progress and state to memory before the window refreshes.